# "Your account does not have access to Claude"

```text
Your account does not have access to Claude. Please login again or contact your administrator.
```

Before Claude Code v2.1.287, this was the text for a revoked OAuth token in non-interactive mode (`-p`) and the Agent SDK. In that setting it meant the login token had been revoked. Starting with v2.1.287, the revoked message in those two places begins `Failed to authenticate: OAuth token revoked.`, which states the cause directly.